Sending the same prompt a second time is the whole remedy that the QuickDesign skill gives for one authentication failure on its MCP connector for claude.ai. The reasoning in its troubleshooting table is that rotation of the refresh token probably ran into a race, and that claude.ai auto-refreshes on the following call. The failure this applies to shows up mid-chat as `401 invalid_token`.